`client.raiseHand()` and `client.lowerHand()` are the Web SDK calls for raising and lowering a hand in the Zoom plugin's Meeting SDK webinars reference. The current state is read from `bRaiseHand` on `client.getCurrentUser()`, and changes show up as `bRaiseHand` in the `user-updated` event payload.

```javascript
client.raiseHand();
client.lowerHand();

const myself = client.getCurrentUser();
console.log('Hand raised:', myself.bRaiseHand);

client.on('user-updated', (payload) => {
  if (payload.bRaiseHand !== undefined) {
    console.log(`${payload.userId} ${payload.bRaiseHand ? 'raised' : 'lowered'} hand`);
  }
});
```

The iOS SDK has methods of the same names, called on `meetingService.getWebinarController()`.